The infrastructure project that Hannelore administers at a publishing house already holds several workload identity pools for build pipelines. She wants Claude in Slack to reach Google Cloud, but she doesn't want to open those older pools to outside tokens along the way.

Her answer is to put Claude's workload identity pool in a Google Cloud project of its own. With a Claude Tag Google Cloud identity connection, Claude exchanges a short-lived token at that pool through `sts.googleapis.com`. When the pool's project is inside a VPC Service Controls perimeter that restricts this API, the ingress rule must allow any identity, and it lets anyone send a token to any pool in the project. A separate project keeps the other pools out of the rule. This works because the pool can live in any project; it doesn't have to be the one that owns the resources Claude uses.